**Redacted content in Claude Code spans**

A trace from Claude Code's beta tracing feature doesn't show what the user typed, the details of a tool's input, or tool content. The spans redact these by default, so their absence is expected. Exporting them is an explicit choice, made by setting a variable to `1`: `OTEL_LOG_USER_PROMPTS` for the prompt text, `OTEL_LOG_TOOL_DETAILS` for tool input details, and `OTEL_LOG_TOOL_CONTENT` for tool content. The line below adds the prompt text:

```bash
export OTEL_LOG_USER_PROMPTS=1
```